**Briefing: behavior, duplication and comments in Anthropic SDK for Java reviews**

The review instructions in REVIEW.md of anthropics/anthropic-sdk-java rank a number of issues as Important, to be reported along with functional bugs. This briefing collects those that concern how a pull request (PR) changes behavior, duplicates logic or explains itself.

**Behavior.** A PR draws a finding if one of its behavior changes remains in effect when the PR's feature is switched off. It draws another if a behavior change lacks a test that fails before the change and passes afterward.

**Caller requests.** Code may not validate, reorder, default or drop any part of a request that the caller built without being reported.

**Duplication.** Three rules deal with things that exist in more than one place:

- Validation that the API performs should not be copied to the client side.
- When the same logic exists more than once, fixing just one copy is Important.
- A hand-written list of fields, variants or names that generated code also carries is Important under two further conditions: missing a member would cause a bug, and there is no tripwire test, meaning a test that would catch the omission.

**Comments.** A comment that restates the code is reported whatever its length. Length matters separately for symbols that are not public, where a comment running past three lines is Important. The rule sets that line limit only for non-public symbols.